**Inherited a project with a pile of Claude Managed Agents sessions. From a fetched session alone, can I tell what it was set up with and whether it's archived?**

You can. The setup shows in `environment_id`, in the `agent` object with the agent configuration, and in the `resources` array, which lists attached files, repos and memory stores.

For archiving, check `archived_at`, a nullable ISO 8601 string. The `created_at` and `updated_at` fields use the same timestamp format.

Identification comes from `type`, which is always `"session"`, plus a unique `id` and a human-readable `title`. Timing statistics are in the `stats` object. One thing you won't find is the workspace, since the session response has no workspace field.